Everything at a small agricultural-sensor startup already lives in Google Cloud, and the founders want their crop-monitoring agent's tool calls to execute on infrastructure that they control rather than somewhere else.

Self-hosted sandboxes for Claude Managed Agents fit, and they are offered in beta on three platforms: the Claude API, Claude Platform on AWS, and Claude Models on Google Cloud (Anthropic managed). The beta header is `managed-agents-2026-04-01`.

The Google Cloud option carries an extra task. There, the startup writes its own worker, the process that claims work items for sessions, and that worker calls the Environments Work endpoints. On a cloud platform the worker authenticates with that platform's credentials instead of the environment service key, and tool calls should run where they cannot reach those credentials or the cloud metadata server.